A robotics lab runs its own worker machines against self-hosted Claude Managed Agents. Last week the lab cut off a retired machine's access and set up a new one. Then it restored a database backup from two weeks ago, and the admin wonders which machines can still get in.

Workers authenticate with environment keys, and a restore rewinds those keys along with the other records. Two consequences follow:

- A key revoked after the backup works again. The retired machine's key is valid once more and has to be revoked a second time.
- A key created after the backup is gone. The new machine needs a fresh one.

The admin handles both with `cma-server-admin` while the restored server runs without sandboxes: `list-keys` shows each environment's keys, `revoke-key` revokes one, and `mint-key` creates a replacement for the lab's own workers whose key is missing.